`always_ask` is the Claude Managed Agents permission policy for a tool whose calls a person must review before they run. A developer puts it on any tool that needs that review. For `mcp_toolset`, the toolset for MCP servers that link an agent to third-party services, `always_ask` is already the default, and the recommendation is to leave it that way.